An admin who sees "Connect a GitHub account to your organization first." while editing a Claude Tag bundle has opened the repository dialog before any GitHub account was linked to the Claude organization. Once an account is linked, the same dialog lets the admin search for a repository, select it, and confirm with **Add**, choosing the **GitHub account** first when several are linked. The path to this dialog is the bundle's **What's in it** list, then **Add**, then **Repository**.